A data engineer has forgotten which variable name one of his team's stored secrets uses, and he also wants to know where that secret ends up in outgoing calls. The `anthropic_beta_vault_credentials` data source, part of the Anthropic Terraform provider (public beta), lists a vault's credentials in `items`, and `items.auth.environment_variable` answers both questions with three read-only attributes. `secret_name` is a String holding the name of the environment variable. `injection_location` tells where in the outbound request the secret value is substituted. `networking` gives the outbound hosts on which the secret value is substituted. He reads `secret_name` for the name, then checks the other two, which are nested attributes, to learn which part of a request and which destinations are involved.